**Our Tag Manager container has piled up years of junk and nobody remembers what half of it does. Can Claude help figure out what's safe to throw out?**

That is the job of `gtm-cleanup`, one of the skills in Google Tag Manager Skills by PaidSync.ai, a plugin in the Claude marketplace. According to PaidSync's listing, the skill finds what a Google Tag Manager container no longer needs and plans a safe cleanup. The items it looks for include paused tags, Universal Analytics tags, triggers and variables that nothing uses, unused built-in variables, and duplicate tags. PaidSync also states that the plugin's skills ask for your approval before any change.